**I build MCP servers, and I heard the Filesystems Working Group has committed to adding `seek`. True? And will conflicting writes and caching be dealt with?**

There is no commitment to add `seek`. The success criteria of the Model Context Protocol (MCP) Filesystems Working Group only require that the accepted work record the group's conclusion on it, since whether the protocol can support `seek` is under investigation.

Your other concerns are firm requirements. The accepted work must define an optimistic concurrency control mechanism, so that two writers avoid a lost update, and a set of typed errors. It must also specify how filesystem operations interact with `notifications/resources/updated`, the time-to-live field `ttlMs`, the cache scope field `cacheScope`, and the `lastModified` annotation.